Single sign-on, abbreviated SSO, can be configured for a team, and the Claude Help Center explains how among its 15 identity management articles. Provisioning with JIT or SCIM is treated as a different task with an article of its own. For the single sign-on configuration specifically, the article to open is "Set up single sign-on (SSO)".